**Which plans include Remote Control for Claude Code? We're on Team and I can't get it going. Would using an API key help?**

An API key won't help, because Remote Control doesn't support API keys. The feature, which lets you steer a local Claude Code session from your phone or a browser, is available on the Pro, Max, Ultra, Team, and Enterprise plans.

Your plan qualifies, but Team and Enterprise have an extra step. An Owner has to enable the Remote Control toggle in Claude Code admin settings before members can use it. Ask an Owner of your organization whether that toggle has been turned on.